**Q: I'm new to Zoom's REST API and want to attach an app to a particular meeting, then take it off again later. Is it true that both actions use the same URL?**

Yes. The In-Meeting Apps tag of the Zoom Meetings API has exactly two operations, and both use `/meetings/{meetingId}/open_apps`. The HTTP method decides what happens. A `POST` adds a meeting app, under the operation ID `meetingAppAdd`, and a `DELETE` deletes a meeting app, under `meetingAppDelete`. An operation ID is the name that Zoom's OpenAPI document gives a call.

```
POST   https://api.zoom.us/v2/meetings/{meetingId}/open_apps
DELETE https://api.zoom.us/v2/meetings/{meetingId}/open_apps
```

This listing comes from the Meetings reference in the partner-built Zoom plugin for Claude (anthropics/knowledge-work-plugins), which advises checking the Zoom API Hub operation page for the exact scopes before implementation.